**Finding out what changed in Anthropic's Privacy Policy**

A Claude user who wants to read the prior wording of Anthropic's Privacy Policy can go to the policy page and select the link at the top labeled Previous Version. Someone who only needs a short account of what changed and when it took effect can read Anthropic's running summary instead. That summary is published in the Anthropic Privacy Center under the title "Updates to our Privacy Policy".